After two language-learning companies merged, one team reaches Claude through AWS and the other through Microsoft. Both want a shared lesson planner in which Claude writes code that calls the vocabulary and progress tools many times.

That design is programmatic tool calling, and it is a stable feature on four platforms:

- Claude API
- Claude Platform on AWS
- Claude Models on Google Cloud (Anthropic managed)
- Microsoft Foundry (hosted on Anthropic)

Teams on Claude Platform on AWS and on Microsoft Foundry (hosted on Anthropic) are both covered. They need the code execution tool at version `code_execution_20260120` or later and a supported model such as `claude-sonnet-5-6`.

One limit comes with the feature: it is not eligible for zero data retention (ZDR). It is built on code execution containers, and data is retained for up to 30 days.